The Playground plugin, listed in the Claude marketplace, generates interactive explorers called playgrounds, and each one is a single HTML file. All of the CSS and all of the JavaScript are written inline in that file. As a result, a playground requires no external dependencies, which is what the plugin's listing means when it calls these explorers self-contained.